**Capping conversation turns in a GitHub Actions run**

A workflow author who wants Claude Code to take no more than a set number of conversation turns can set that cap through a CLI flag. With the Claude Code Base Action (`anthropics/claude-code-base-action`), the flag goes into the `claude_args` input, alongside any others such as the allowed tools. For a limit of five turns, the line to add is `--max-turns 5`, using the flag `--max-turns`.